**The Study Intervention Chapter of the FDA Clinical Protocol Template**

Anthropic's GitHub repository anthropics/healthcare contains a healthcare plugin, and that plugin's clinical-trial-protocol skill ships with an asset named FDA-Clinical-Protocol-Template.md. The file is a suggested protocol format for Phase 2 and 3 trials funded by the National Institutes of Health (NIH) and conducted under an Investigational New Drug (IND) or Investigational Device Exemption (IDE) application. Section 6 of the template, Study Intervention, includes the subsections 6.1.1 Study Intervention Description, 6.1.2 Dosing and Administration, and 6.2.1 Acquisition and accountability.

Subsection 6.1.1 establishes what is being tested. The writer describes each study intervention and the control product. The template lists where product information can usually be obtained. An investigational drug or biologic is covered by its Investigator's Brochure (IB). A licensed or approved drug or biologic has a package insert, and a licensed device has device labeling. An investigational device has proposed labeling and/or a material safety data sheet (MSDS), while a marketed device has final labeling. The same subsection asks whether the intervention is commercially available and used in accordance with its approved labeling. When the intervention is a device, the writer also notes whether any modifications were performed for the study.

Subsection 6.2.1 turns from identity to supply. It asks how the intervention and the control product will be provided to the investigator, and how and by whom the intervention will be distributed, including any participation of a drug repository or pharmacy. Plans for disposing of expired product or returning unused product belong here too. The template allows the detailed information to appear in a manual of procedures (MOP) or a separate standard operating procedure (SOP).